**Defining a subagent's role and tasks in a Claude Code plugin**

Stating what a plugin's subagent is expert in and which tasks it handles is done in the YAML frontmatter of a Markdown file. In the format shown by the `plugin-structure` skill of the plugin-dev plugin, `description` carries the role and expertise, `capabilities` lists the specific tasks, and the body below the frontmatter gives detailed instructions. Claude Code loads such `.md` files automatically when they are in the plugin's `agents/` directory, as with the skill's example files:

```
agents/code-reviewer.md
agents/test-generator.md
agents/refactorer.md
```